A shopping agent that builds plans has three things tested first in the commerce-builder Claude Code plugin: whether the budget holds from step to step, whether its fan-out searches stay inside `max_tool_calls`, and whether the plan appears through the `present_plan` presentation tool, which the `ui_components` check confirms. The `/add-commerce-flow` command, from the anthropics/commerce-agents repository, lists these as the starter eval behaviors for the flow called `planning-goals`.